**I changed `server.config` in my Helm values for self-hosted Claude Managed Agents. What's the upgrade command, and do I only pass the file I touched?**

Pass everything your servers currently use. Helm can drop any values file or `--set` value that you omit, so supplying just the edited file risks losing the others.

Run this from the top directory of the installed release's archive, adding each of your existing values files and `--set` values:

```bash
helm upgrade cma-server kubernetes/server/chart --namespace cma-server --wait
```

Here `kubernetes/server/chart` is the server Helm chart inside the archive, and `server.config` is the chart value that holds the server's YAML settings. After the command finishes, you still need to restart the servers and check the rollout.